**How can I tell from Python whether a Claude Managed Agents session is still working?**

Retrieve the session by ID and read the `status` attribute on the result. Claude Managed Agents is in beta, and the Python SDK puts the call under `client.beta`:

```python
retrieved = client.beta.sessions.retrieve(session.id)
print(f"Status: {retrieved.status}")
```

`running` means the agent is executing, and `rescheduling` means it is retrying automatically after a transient error. `idle` means it is waiting for input, which is also where a session goes after completing its work. `terminated` means the session was archived or hit an unrecoverable error. A session can be `idle` while a workflow run is still open, so that status alone doesn't prove everything has finished.